Before filing a help-desk ticket, Ingrid, a QA lead, wants to know whether her company banned a Claude Code plugin catalog outright or simply never approved it. Her attempt to add it failed with `Marketplace source '<source>' is blocked by enterprise policy`.

Two managed settings, both controlled by the administrator, can produce that line. `strictKnownMarketplaces` is an allowlist of marketplace sources, where a marketplace is a catalog of plugins. `blockedMarketplaces` is a blocklist.

The remainder of the message tells them apart. Ingrid's includes `Allowed sources: <list>`, and that text means the refusal comes from the `strictKnownMarketplaces` allowlist and not from the blocklist. Her ticket can therefore ask the administrator to allow the source. In the meantime she can add one of the sources that the message names.